**Making a Claude button larger or smaller**

Resizing a Claude Platform OAuth (beta) sign-in or Linked billing button takes one edit. Its gap, padding and other scalable dimensions follow the pattern `calc(Nem / 14)`, with N being the pixel value at 14-pixel text, so they follow the text size. The value `0.875rem` appears twice in the `.claude-button` rule. The copy in the `font` line must be left alone. The one to change is in the separate `font-size` line.

```css
gap: calc(10em / 14);                     /* 10 pixels at 14-pixel text */
padding: calc(8em / 14) calc(12em / 14);  /* 8 and 12 pixels at 14-pixel text */
font-size: 0.875rem;                      /* the line to edit */
```